**Memory tool: file size limits and `view_range`**

The memory tool of the Claude API stores Claude's notes as files in storage that your application controls, so size limits belong to your implementation. Track how big each memory file is and set a cap on how large it may grow. Reads can be limited too: consider capping the number of characters that the `view` command, which Claude uses to read memory, sends back in one result. When a file is longer than that cap, Claude can page through the remainder with the `view_range` parameter.